Auto-reload for credits isn't available with ACH payments on a self-serve Claude Enterprise plan. Credits are purchased upfront on self-serve plans to pay for usage, and ACH is a push-based method in which the organization initiates the transfer from its bank. An organization that pays by ACH and wants auto-reload can add a credit card to its account and set it up that way.